**`pricing.multiplier` in the Claude apps gateway**

`pricing.multiplier` scales the cost that the Claude apps gateway's usage meter counts toward spend limits. The meter first picks a rate for the request, whether from a `pricing.overrides` row, a list price, or the unknown-model tier, and then multiplies the amount by this setting. The default is `1`. It requires a gateway server running Claude Code v2.1.227 or later.